**How to continue when a Zoom Windows Meeting SDK problem survives the checklist**

The partner-built Zoom plugin in the GitHub repository anthropics/knowledge-work-plugins is a Claude plugin for planning, building, and debugging Zoom integrations. Its "Common Issues & Troubleshooting Checklist" for the Windows Meeting SDK first sorts failures by stage: compilation, authentication, meeting join and video capture. For problems still unresolved after that, it closes with five steps under the heading "Still Having Issues?".

1. **Read the SDK logs.** The checklist gives their location as `%APPDATA%\Zoom\logs\`, where `%APPDATA%` is the Windows environment variable for the user's application data folder.
2. **Turn on debug output.** Add `std::cout` statements, which write to the C++ standard output stream, to all callbacks. A callback is a method in your code that the SDK invokes to report an event.
3. **Confirm which SDK version you are using.** Different versions have different requirements, according to the checklist, and the checklist itself is based on Zoom Windows Meeting SDK v6.7.2.26830.
4. **Compare against a working example.** The checklist refers to the plugin's Authentication Pattern document, which it describes as complete working auth code.
5. **Look through the Zoom Developer Forums.**

The checklist also lists related documents by topic. The Windows Message Loop guide explains why callbacks don't fire, the Build Errors Guide covers header dependency issues, and the Interface Methods Guide lists required virtual methods.